The status-report skill, part of Anthropic's Operations plugin, advises being honest about risks when writing a status report for leadership or stakeholders. It grounds the advice in trust. The tip is titled "Be honest about risks", and its explanation reads: "Surfacing issues early builds trust. Surprises erode it."